**`bash_code_execution_tool_result_error` codes**

`bash_code_execution_tool_result_error` is the error object that can fill the `content` of a `bash_code_execution_tool_result` block, the block for bash code execution outcomes in the beta Claude Messages API (`POST /v1/messages`). Five values are defined for its `error_code`:

- `invalid_tool_input`
- `unavailable`
- `too_many_requests`
- `execution_time_exceeded`
- `output_file_too_large`

```json
{"type": "bash_code_execution_tool_result_error", "error_code": "output_file_too_large"}
```